`session.error` is how Claude Managed Agents (beta) reports a failure of something the session depends on during a dynamic workflow run, such as the model, an MCP server or credentials. The event arrives on the stream of the failing thread, a thread being one agent's context-isolated event stream. It doesn't end the run by itself. The run ends only if the failure makes one of the run's threads fail and the workflow lets that end the run, in which case `workflow_run.status_ended` carries `result.error.type` `program_error`.